**Setting an alert on connector write calls**

*I want an alert when a connector's `write_call_count` drops against its trailing average. Data comes from connector usage in the Claude Enterprise Analytics API, and our Cowork sessions run in the cloud. Any false alarms to expect?*

Watch for December 14, 2026. For organizations whose Cowork sessions run in the cloud (in Anthropic-managed environments), `write_call_count` and `read_call_count` can both fall on that date, because some calls move to `unclassified_call_count`. The drop can come from that move alone.

A trailing average that includes days before December 14 compares totals across the change, which you should not do. Rebuild the baseline from days on or after December 14. Expect `unclassified_call_count` to be able to rise that day too, with no change in use.